Fixing a failing test is one specific task, and something has to be running in order to carry it out and produce results. On Anthropic's managed harness, that something is a live instance of an agent (the model, prompt and tool definition) operating within an environment (the configuration for where it runs). A developer launches it by referencing both. The term for this running instance in Claude Managed Agents, a beta product, is session.